Grace, an HR systems developer, adds approval buttons to her Zoom chat bot's messages, but managers tell her the buttons cannot be clicked. According to the Zoom plugin's Team Chat troubleshooting guide, in Anthropic's knowledge-work-plugins repository, buttons in a chatbot message are not clickable when the `value` field is missing. Buttons are items inside a block with `"type": "actions"`, and each item needs both `text` and `value`. Grace's items looked like `{ "text": "Click Me" }`, which the guide marks as incorrect. The correct form is:

```javascript
{
  "type": "actions",
  "items": [
    { "text": "Click Me", "value": "clicked" }
  ]
}
```

She goes through every button in her messages and gives each one a `value` next to its `text`.